A week before launch, the operations lead at a jewelry shop asks whether sign-in for the new assistant came ready-made with the tooling her developer used. She has the same question about the controls over what the assistant remembers.

According to the README of commerce-builder, the Claude Code plugin in Anthropic's anthropics/commerce-agents repository, these are the shop's to build. Authentication, and the memory controls a deployment owes its users, are wired by the deployment. The README points to the repository's `docs/safety.md`, which lists them. Her developer should open that file and wire the listed items into the shop's own deployment. This matches the repository's main README, which states: "Business rules, authorization, and compliance are the deployment's." Running `/scaffold-commerce-agent` and the plugin's other commands still leaves this wiring to the shop.